At a design agency, Luc builds a new clickable prototype for the same retail client almost every week. Each time he starts in Claude Cowork, he supplies the client's component library again and restates how the team likes things done.

A Cowork project removes that repetition. Luc already has a working folder, the single folder on his machine that holds the flow spec, the component library export, the tokens and sample content, and that Cowork reads from and writes the prototype HTML into. Because he prototypes regularly, he should create a Cowork project from that folder. The library and his conventions then stay attached, ready for the next flow he prototypes for that client.